**`TYPOGRAPHY_PROMPT`**

`TYPOGRAPHY_PROMPT` is the typography-only prompt in the Claude Cookbook guide "Prompting for frontend aesthetics" (October 21, 2025). It shows how to isolate one design dimension so that Claude improves one aspect of a frontend without changing the others. The guidance is wrapped in `<use_interesting_fonts>` tags. In Python it is appended to `BASE_SYSTEM_PROMPT` (the frontend-engineer instructions) and passed to the notebook's helper, which streams from `claude-sonnet-5-5` and saves the HTML. The prompt is shortened here to its opening lines:

```python
TYPOGRAPHY_PROMPT = """
<use_interesting_fonts>
Typography instantly signals quality. Avoid using boring, generic fonts.
**Never use:** Inter, Roboto, Open Sans, Lato, default system fonts
</use_interesting_fonts>
"""

USER_PROMPT = "Create a SaaS landing page for a project management tool"

generate_html_with_claude(BASE_SYSTEM_PROMPT + "\n\n" + TYPOGRAPHY_PROMPT, USER_PROMPT)
```